**Design note: where things happen in a Claude Managed Agents session**

A Claude Managed Agents session involves model calls, tool execution and stored data. Claude Platform's data residency controls treat these separately, so a design should account for each one.

*Model requests.* The inference geo is the geography in which model inference runs. Setting `inference_geo` in an agent's model configuration pins it for the sessions that run that agent. One session can depart from the pin through an override supplied when the session is created. An agent with no pin uses the workspace's default inference geo, applied on each request. The parameter needs a Claude 4.6 or later model.

*Storage and endpoint processing.* The workspace geo, an independent setting made at the workspace level in the Claude Console, covers data at rest and endpoint processing such as code execution and image transcoding. Managed Agents honors whatever workspace geo is configured there. Claude Platform on AWS is a special case: the setting is not configurable, and Managed Agents sessions on that platform run with workspace geo `"us"`.

*Tools and files.* With a self-hosted sandbox, both tool execution and the sandbox filesystem remain on infrastructure under your control.

*Memory.* Self-hosting the sandbox does not relocate attached memory stores. Anthropic continues to store their contents, and a copy is placed in your sandbox for the session.

| Concern | Governed by |
| --- | --- |
| Model inference | Agent pin, session override, or workspace default |
| Data at rest, endpoint processing | Workspace geo |
| Tool execution, sandbox files | Your infrastructure, when self-hosted |
| Memory store contents | Stored by Anthropic |